A release dashboard at an accounting firm shows a blank cell under "safety check" each time a new Claude add-on is published, and the developer suspects a parsing bug. The dashboard reads the verdict straight from the upload response.

Nothing is broken. In a Claude Enterprise organization with content scanning on, the Plugins API answers `POST /v1/organizations/plugins` before the scan of the new plugin has finished. The `content_scan` object, which holds the served version's scan result, looks like this in the response:

```json
"content_scan": { "status": "processing", "assessment": null, "reason": null }
```

The verdict arrives asynchronously. `assessment` is set only once `status` is `completed`, and it is then `pass`, `warn`, `fail` or `unknown`; `status` can also end as `errored`. The dashboard should display "pending" at first and read the plugin again later with `GET /v1/organizations/plugins/{plugin_id}`, which requires the `read:plugins` scope.